Moving the Claude Cookbook's repository reviewer from hand-run notebook cells to cron means replacing each cycle with a single script call. The scheduler starts a Python program that lives in a dedicated service directory, outside the repository under review, and passes it that repository as an argument. Schemas and the functions that read the agent's replies match those in the notebook. It is worth reading once before any schedule is set. This Claude Agent SDK program sits beside the notebook under the name `scheduled_review.py`.